A Claude Platform organization that holds approval to offer Enterprise Frontier Safeguards (EFS) and has accepted the EFS terms is useful even to a company serving customers on Claude Platform on AWS or Claude Models on Google Cloud (Anthropic managed). For those platforms, that organization is the place from which the API download of the EFS eligibility list is made. A company without such an organization has another option, because its Anthropic account team is able to send the eligibility list as a file.